A game developer is building a grumpy innkeeper character, and she wants each reply to open in the innkeeper's voice with no polite introduction in front of it. Anthropic's article "Best practices for prompt engineering for 2026," published November 10, 2025, describes an advanced technique for this called prefilling, which means starting the AI's response for it in order to guide format, tone or structure. The article calls it particularly powerful for enforcing output formats or skipping preambles.

It lists four occasions for prefilling: when the output must be JSON, XML or another structured format, when conversational preambles should be skipped, when a specific voice or character must be maintained, and when someone wants to control how the response begins. The last three apply to the developer. As the article describes the technique, she writes the innkeeper's first few words herself and the AI continues from them.